**Which side is older matters when MCP tool schemas loosen**

When a Model Context Protocol (MCP) client and server disagree on version, an updated client with an older server behaves differently from an older client with an updated server. That directional nuance qualifies an otherwise wire-format backward compatible change: relaxing a tool's `inputSchema`, `outputSchema` and `structuredContent` toward JSON Schema 2020-12. The change comes from SEP-2106, a Standards Track proposal created on 2026-01-06 that reached Final status. Later protocol changes are not reflected in the proposal's text and appear in the current specification and its changelog.